**Q: Claude Fable 5.2's answers are too long for my chat UI, so I turned effort down. They're basically the same length. Why?**

On Claude Fable 5.2 and Claude Mythos 5.2, effort barely changes how long replies are. It's mainly your control for thinking depth, latency and cost, so ask for the length and tone you want in the prompt.

Two related points for these models. Choose the level by running an effort sweep, meaning a test of several levels on your own evals, rather than carrying settings over from Claude Fable 5.1. And at `high` effort and above, set a large `max_tokens`: it's a hard limit on total output, counting thinking plus response text.